**Q: I've written plenty of trade memos and usually add "the ranking is sensitive to weighting" when the winner wobbles. What does the Claude for Manufacturing plugin want there?**

Its trade-study-report skill treats that phrase as a vague caveat and tells Claude to name the specific weighting where the winner flips, with actual numbers. The skill's example reads: "Option A wins at the stated weighting — cost 30%, mass 25%. It also wins everywhere cost stays above 27%. Below that, Option B takes it." The example adds that the two are separated by 0.03 on the weighted total. The skill considers this materially more useful than "Option A wins, 6.8 to 6.5," because bare totals for winner and runner-up tell a reviewer nothing about how much to trust the result.